The CKEditor plugin for Claude handles the whole setup workflow for the CKEditor 5 rich-text editor. That workflow includes picking an install method from npm, CDN or ZIP, selecting an editor type, and wiring up framework wrappers. It also takes in configuring CKEditor's own plugins and toolbar items, loading CSS, and setting license keys, for the free (GPL) edition as well as the premium edition.